List Plugins (`GET /v1/organizations/plugins`) in the Claude API has a rate limit of 300 requests per minute. The limit applies to the organization the key was created in, or to the parent organization when the key has no organization of its own. It is not reserved for this endpoint: all Plugins API `GET` requests and validation requests share it. The Plugins API is for Claude Enterprise organizations only, excluding those with HIPAA readiness enabled, and Claude Platform (Claude Console) organizations do not have access.